**Q: Our token service only verifies `HS256` with a shared secret. Enough for the grants that a self-hosted Claude Managed Agents deployment signs?**

No. `HS256` isn't among the accepted algorithms for a workload authorization grant, the JWT that the deployment trades for an access token. The signature has to be `RS256`, `ES256`, `ES384`, or `ES512`.

Verification uses a key set, specifically the one that your authorization server trusts for the grant's `iss` claim. That is the key set at the deployment's `jwks_uri`. Ask the deployment's operator for it together with the deployment's issuer URL, then trust both for grants. If your server can't make this signature check, it must not accept grants, and the operator should first ask their Anthropic account team.